**Making Claude Code's status display match a shell prompt**

Over several years, Mei has tuned her shell prompt until it shows just what she wants while administering servers, and she would like the status line in Claude Code to feel equally familiar. She had planned to work out the configuration by hand.

Claude Code has a command for the job, `/statusline`, which configures the status line in one of two ways. Run bare, it auto-configures the status line from her shell prompt:

```
/statusline
```

Alternatively she can describe what she wants in her own words. Text typed after a command name becomes its arguments, so she writes `/statusline` at the start of the message and follows it with the description. Because her prompt is already the way she likes it, Mei picks the no-argument form.